A path-segment `subject_prefix` scopes an Anthropic Workload Identity Federation rule to one namespace of SPIFFE workloads. The value below matches every workload registered under the `inference` namespace in the `prod.example.com` trust domain. Each further namespace should get a separate rule and a separate Anthropic service account instead of a broader pattern on the existing rule.

```json
"match": {
  "subject_prefix": "spiffe://prod.example.com/ns/inference/*",
  "audience": "https://api.anthropic.com"
}
```